"MERV 13 Pleated Furnace Filter — 20x25x1, 6-Pack" is a model product title: the item comes first, and the details that distinguish it follow. Brand, model, size and material belong in a title when they matter to a buyer, while a lone stock code such as `HVAC-FLT-2025-B` or a run of keywords does not qualify. Since product copy conveys a store's voice just as email does, Claude is also instructed to read the shared voice profile before rewriting. This guidance comes from the catalog refresh in the `seo-ai-visibility` skill of Anthropic's Small Business plugin.